**Q: A colleague told me the Atlar connector for Claude only covers balances and transactions, with nothing for approval chains, payment schedules or sweeping rules. Is she right?**

She is mistaken. The Atlar connector, which lets Claude query live data from the Atlar treasury platform, has a tool named for each of those three: `query_approval_chains`, `query_payment_schedules` and `query_sweeping_rules`. Its tool list in the Claude marketplace also includes `query_categorization_rules` and two credit transfer tools, `query_credit_transfer_batches` and `query_credit_transfer_templates`. All six names begin with the `query_` prefix. According to Atlar's listing, queries through the connector follow the same role-based permissions and audit trail as inside Atlar itself.